The Detailed Device Description in Section 6.1 of the clinical-trial-protocol skill (Anthropic's anthropics/healthcare repository) covers physical characteristics such as size, weight, dimensions and shape. It lists all materials in contact with tissue or blood and describes each major component and its function. It separates principle of operation, meaning how the device works at a technical level, from mechanism of action, meaning how the device achieves its clinical effect. If applicable, it adds the power source and the software/firmware version and key functions.